**What a Claude Tag session has checked out at the start**

A Claude Tag session in Slack begins with no repositories checked out. It clones a GitHub repository only when the request names one, so the repository belongs in the first message. For a repository called `acme/data-pipeline`, an opening message looks like this:

```text
@Claude in acme/data-pipeline, how does the export retry logic decide when to give up? Name the files involved.
```

The phrase "in acme/data-pipeline" is what tells Claude which repository to clone.